**Where to start if you have never built an MCP server for Claude**

A developer who is new to MCP servers (programs that supply tools to Claude) and wants to see every piece working before adding authentication, hosting and real tools should follow Anthropic's quickstart "Build your first MCP server for Claude". The result is a local server with a single `roll_dice` tool, written in roughly 50 lines of JavaScript that run without a build step. The client used to try it is Claude Code, the command-line coding tool from Anthropic.